**Setting and reading speed on Messages from C#**

A C# developer who wants to set a speed on a Messages request, and find a speed value in the usage data, needs release 12.58.0 or newer of the Anthropic C# SDK. That release, published on 2026-10-15, introduced two names for this purpose. The parameter is called `speed`, and the field under usage is `usage.speed`.